# Assess, plan, execute, sustain: a change from start to finish

The change-request skill in Anthropic's Operations plugin (repository `anthropics/knowledge-work-plugins`) has Claude organize each request around an assess-plan-execute-sustain framework. The four stages run in order.

**Stage 1, Assess.** The work opens with four questions. What is changing? Who is affected? How significant is the change, on a scale of Low, Medium or High? What resistance should be expected?

**Stage 2, Plan.** Four items are prepared at this stage. A communication plan settles who hears what, when and how. A training plan identifies the skills people need and how to deliver them. A support plan covers the help desk, champions and FAQs. A timeline with milestones completes the set.

**Stage 3, Execute.** The change is announced along with an explanation of the "why". People are trained and supported, adoption is monitored, and resistance is addressed.

**Stage 4, Sustain.** The last stage measures adoption and effectiveness, reinforces the new behaviors, deals with lingering issues and documents the lessons learned.

Several themes appear in more than one stage. Resistance is anticipated during Assess and addressed during Execute. Training and support are designed during Plan and delivered during Execute. Adoption is monitored during Execute and then measured, together with effectiveness, during Sustain.